`first_id` and `last_id` are response fields of the List Workspaces endpoint (`GET /v1/organizations/workspaces`) in the Claude API's beta organization API, and each is a string or null. `first_id` is the first ID in the `data` list and can be sent as the `before_id` query parameter to get the previous page. `last_id` is the last ID in `data` and can be sent as `after_id` to get the next page. `before_id` isn't accepted when filtering by `user_profile_ids[]`.